**`overflowX`, `maxLines` and `wrap` for Claude Code mods**

`overflowX="scroll"`, `maxLines` and `wrap="clip"` became available to Claude Code mods in version 2.1.326 (November 16, 2026). They belong to two different elements. `overflowX="scroll"` goes on a mod's `Box`, while `maxLines` and `wrap="clip"` go on its `Text`.

```
Box:  overflowX="scroll"
Text: maxLines
Text: wrap="clip"
```